# How to bring a Claude apps gateway live on Kubernetes

These steps take a built Claude apps gateway image, whose command is `claude gateway --config /etc/claude/gateway.yaml`, to the point where Claude Code users sign in through it.

1. **Create a Deployment.** The gateway is stateless, so treat it as you treat other stateless services.
2. **Separate config from secrets.** Mount the gateway YAML from a ConfigMap and put secrets in a Secret. The YAML can read a mounted secret with `${file:/path/to/secret}` or take it from an environment variable. Where the platform offers workload identity, prefer it to static keys.
3. **Expose it through an Ingress.** Terminate TLS there, and make `listen.public_url` the Ingress hostname.
4. **Add both probes.** The liveness probe calls `GET /healthz`, and the readiness probe calls `GET /readyz`.
5. **Collect stderr.** Two streams arrive on it. Audit events are single-line JSON, one per security-relevant event, so pipe stderr to your log aggregator. Operational logs are human-readable lines prefixed with `[gateway]` that cover boot, warnings, and upstream errors.
6. **Point developers at the gateway.** After it is serving, deliver three managed settings to every developer machine: `forceLoginMethod`, `forceLoginGatewayUrl`, and `parentSettingsBehavior: "merge"`. Use MDM, or write the per-OS `managed-settings.json` yourself.

The last step changes what developers can do. With those settings deployed, a leftover API key or claude.ai login no longer counts as a sign-in for Claude Code. Send your sign-in instructions together with the push.